The sponsor of a Model Context Protocol (MCP) Specification Enhancement Proposal (SEP) is the person who acts for the sponsoring group and is responsible for the SEP's status, its labels and the tracking of its implementation. The sponsor reviews the proposal and requests changes, presents it together with the author, brings it to the Core Maintainers for review, verifies the artifacts required for Final, and makes the status changes as the SEP moves through the workflow.